A portfolio manager inherits a manufacturer's renewal from a colleague and cannot tell which numbers have slipped since last year or whether the forecast is believable.

In Claude Cowork, given the underwriting workbook and data from the S&P Global connector, Claude can check each ratio against policy and show its movement since the last review. In the Acme Manufacturing example, DSCR was 1.42x against a 1.25x minimum (down from 1.68x), funded debt / EBITDA was 3.1x under a 3.5x ceiling (up from 2.4x), and the current ratio of 1.35x passed its 1.20x minimum. Fixed charge coverage, at 1.18x, failed a 1.20x minimum.

Claude can also catch assumptions that conflict with the statements or the borrower's guidance. In the same example, it flagged 8% revenue growth in `Assumptions!B22` against guidance of 4-6%. The credit decision remains with the manager.